A sales team lead gets a scheduled digest from Claude in her Slack channel. This morning's edition finally looked right: short items, clear order, nothing extra. She starts drafting a long description of that layout so that future editions will match, and she struggles to put it into words.

She doesn't need to write it out. In Claude Tag (Claude in Slack), a recurring monitor or digest should have a specified output format, and spelling it out is one way to do that. Once a post matches the format she wants, she can also point Claude at that post directly:

```text
@Claude use the format from your 9am post going forward.
```

The existing post serves as the example, and her message names which post she means.